**GitHub's Secret scanning partner program and Claude API keys**

GitHub's Secret scanning partner program, through which Anthropic partners with GitHub, adds a layer of protection for accidentally exposed Claude API keys. GitHub scans public repositories for these keys and notifies Anthropic immediately when it detects one. Anthropic then deactivates the exposed key automatically and sends the affected user a detailed email about the incident. A user who receives that email should delete the key instead of turning it back on, create a new key, and update any apps that used the old one.